# Worked example: retiring an hourly inventory agent

An operations team runs an inventory agent with Claude Managed Agents (beta) on Claude Models on Google Cloud (Anthropic managed). A scheduled deployment starts a new session, one run of the agent, every hour. At 14:20 the team decides to halt it. The 14:00 session is still working, and the next run is due at 15:00.

Access on this platform is governed by Google Cloud IAM, so the obvious first idea is to revoke the Google Cloud access that the workload uses. The table compares that action with the Managed Agents controls.

| Action at 14:20 | The 14:00 session | The 15:00 scheduled run |
| --- | --- | --- |
| Revoke Google Cloud access | Keeps running | Not stopped |
| Pause the deployment | Keeps running | Does not start, but manual runs remain allowed |
| Archive the deployment | Keeps running | Does not start, and the schedule is over for good |
| Send `user.interrupt` to the session | Model response stops immediately, and a running tool call can complete first | Not stopped |

No single row clears both columns. Revocation clears neither of them: IAM controls access, but withdrawing it halts neither a live session nor a schedule.

The team therefore combines two actions. It begins with `user.interrupt`, sent by itself to the 14:00 session, which is the first of the Managed Agents stop steps. It then pauses the deployment, because the agent may be needed again next week. If the agent were being retired permanently, archiving the deployment would be the choice. The session has no workflow runs open, so it goes `idle` after the interrupt. An open workflow run would have survived the interrupt and could have kept the session `running`.